A network architect named Aiko runs an internal gateway for language-model traffic. Her developers use Claude Code with Claude Platform on AWS, and she wants their requests to pass through the gateway like every other model call.

The Claude Code variable `ANTHROPIC_AWS_BASE_URL` overrides the Claude Platform on AWS endpoint URL. It is meant for two cases: routing through an LLM gateway, as Aiko wants, and using a custom region. She sets it before `claude` starts:

```bash
export ANTHROPIC_AWS_BASE_URL="https://llm-gateway.example.com"
```

Left unset, the endpoint defaults to `https://aws-external-anthropic.{region}.api.aws`. Claude Code fills in the region using the same precedence that it uses on Amazon Bedrock. The override changes the address, and `ANTHROPIC_AWS_WORKSPACE_ID` is still the required variable for Claude Platform on AWS. To apply the address to a whole project, Aiko can put it under the `env` key in `.claude/settings.json`.